**My load balancer already routes on the MCP headers. Why should my server also compare them with the JSON body?**

Because the two components would otherwise trust different sources of truth. In the Model Context Protocol (MCP) Streamable HTTP transport, revision 2026-07-28, clients mirror parts of the JSON-RPC body into HTTP headers such as `Mcp-Method` and `Mcp-Name`. Any server that processes the request body MUST reject a request whose header values do not match the corresponding body values.

The risk is a security vulnerability in setups like yours. The load balancer routes on what the header says, while the MCP server executes what the body says. If nobody checks that the two agree, a request can be routed as one thing and run as another. Server-side validation closes that gap.